**I'd like to try my MCP App in Claude, but I'm on the Free plan. Aren't custom connectors only for paying users?**

You don't need to upgrade. Custom connectors, the feature for adding your own MCP server to Claude by its URL, are available on all Claude plans. The Free plan has a limit: it allows one custom connector. That is enough to test a single MCP App server.

To use it, expose your local server to the internet, for example with a `cloudflared` tunnel, append `/mcp` to the generated URL, and add it from your profile under **Settings**, **Connectors**, **Add custom connector**. If your one Free plan connector is already in use, the basic-host test host in the `modelcontextprotocol/ext-apps` repository is another way to see the app render.